Hana teaches a weekend coding class and is preparing a starter Python project in which students write tools for an AI assistant. Her students habitually trace their code with `print()`, and she wants one safe habit to teach them instead.

For a Python Model Context Protocol (MCP) server, the recommended approach is the standard library `logging` module, which writes to stderr. Each module gets one logger, created with `logging.getLogger(__name__)`, and the tools call that logger:

```python
import logging

logger = logging.getLogger(__name__)

# Instead of: print("Processing request")
logger.info("Processing request")  # writes to stderr
```

The choice matters for servers running over STDIO: `print()` goes to stdout by default, and stdout output corrupts the JSON-RPC messages and breaks the server. Hana puts the logger line at the top of every module in the template.